A failed save does not bring the old credential back. If code in a Claude Managed Agents (beta) `limited` sandbox archives or deletes a vault or vault credential and that call goes through, the old credential is unusable from then on, whether or not the new one gets stored. Keep this archive-or-delete replacement out of sandbox code, and issue the calls that save vault credentials from CI, your servers or your own machine.